The singleton hierarchy guide in the Zoom plugin of Anthropic's knowledge-work-plugins repository sums up Zoom Video SDK navigation on Windows in one line: "Start at `IZoomVideoSDK`, navigate to helpers for YOUR streams, navigate to users for THEIR streams." Helpers such as the video helper control the local user's own camera, while user objects lead to other participants' video.

```cpp
sdk->getVideoHelper()->startVideo();  // Starts YOUR camera
remoteUser->GetVideoCanvas()->subscribeWithView(hwnd, ...);
```